# Decision guide: what each switch controls in the Enterprise Admin Console for Claude Desktop

Administrators who manage Claude Desktop with the Enterprise Admin Console can control some of the records that Anthropic stores, but not all of them.

| Record | Control | When Anthropic stores it |
| - | - | - |
| Compliance API Activity Feed | **Compliance API** switch | For events that happen while the switch is on |
| Audit logs | Not affected by the **Compliance API** switch | Whether the switch is on or off |
| Usage analytics | **Report desktop usage to this organization** | Reported only while on; off by default |
| Essential and non-essential telemetry | **Telemetry & updates** page | Unless turned off |
| Service logs | Not affected by the telemetry switches | Whether telemetry is on or off |

**To record configuration saves,** turn on the **Compliance API** switch. The Activity Feed covers events such as Claude sign-ins, role changes, and saves of the Claude Desktop configuration and permission policies. Switching it off later leaves recorded events in place.

**For invitations, sign-outs, or group changes,** the audit logs already hold those events, along with sign-ins and role changes.

**For session, token, and estimated-cost counts** per user, conversation, and model, enable the usage switch on **Telemetry & updates**. Counts hold no prompt, response, or file content. Disabling the switch doesn't erase counts already received, and if an administrator deletes them, Anthropic keeps a record of the request.

**To stop crash and error reports (essential telemetry) or product analytics (non-essential telemetry),** turn them off. Neither contains prompt or response content. Claude Desktop 20.3155.0 or later also sends no crash or error reports under certain data terms, such as zero data retention.

Service logs cover the console, Claude sign-in, and the requests that users' apps send to Anthropic. Analytics of the console and Claude sign-in are likewise unaffected by the telemetry switches.